List cost is the quantity that a Claude Managed Agents session budget (a dollar cap on one session) is measured against. The platform meters it from three sources: the tokens the session uses, the web searches it runs, and the time the session spends running. Enforcement of the budget is handled by the platform itself, and any model that has a list price can be used with one.